Luis runs two Claude Code sessions on a Saturday, both touching the same event schedule artifact for his cycling club. One session publishes a route change. Minutes later, the other session tries to publish new start times and is turned away, and a further attempt ends in a red line beginning `Not published: Claude sent the same content again`.

The cause is the version that the first session published. Claude Code turns a publish away when the artifact has a newer version, whether it came from another of your sessions or from an editor of the artifact. If Claude then repeats the same publish, Claude Code can stop the repeat with that line, leaving the artifact as it was. Luis reads the line's ending: it says either that Claude needs to work from the newer version first, or that publishing once more should go through.